Bubble AI credits are not used when a user builds a Bubble app through Claude, according to Bubble's listing in the Claude marketplace. The listing adds a condition on the Claude side: the usage limits of the user's Claude plan may apply. It also says that getting started with Bubble, the visual app builder behind the plugin, is free.